**Why does `max_tokens: 0` get rejected in a Message Batch? It seems harmless, since it generates nothing.**

That setting is used for cache pre-warming, meaning a request that writes a prompt cache entry ahead of the follow-up request meant to read it. The Message Batches API doesn't support it because of timing: an ephemeral cache entry written during batch processing would likely expire before the follow-up request runs. The warm-up would probably be wasted, and a batched request containing `max_tokens: 0` returns a validation error. Every request inside a batch needs `max_tokens` set to `1` or higher.